A paralegal named Irene adds her firm's Claude plugin and opens it in chat on the web. Some of its parts are grayed out, and she wonders whether the install failed.

Nothing is broken. A Claude plugin is a package of several kinds of components, and they don't all run everywhere. The skills and commands in a plugin work in chat, in Claude Cowork, and in Claude Code. Hooks and sub-agents are different: they run only in Cowork and Claude Code, which is why chat displays them grayed out.

Irene can keep using the plugin's skills in chat by typing "/" or clicking the "+" button. When her work depends on the plugin's sub-agents or hooks, she should move it to Cowork or Claude Code, where the same plugin is available because it is saved to her account.